Priya runs cloud billing for a software company whose developers reach Claude through the Claude apps gateway. Her finance team wants to see which developer caused which part of the AWS bill, and the role the gateway needs lives in a different AWS account.

Claude Code 2.1.318 added a setting for both needs: `assume_role` on `mantle` upstreams of the Claude apps gateway. It serves two purposes: using a role in another AWS account, and per-developer AWS cost attribution. Priya asks the gateway's administrator to set `assume_role` on the gateway's `mantle` upstream, which is the upstream type that this release added it to.